Tracking whether someone has opened or closed the API key exception in a Claude Console organization doesn't require watching the Security page. Toggling **Allow API keys to perform sensitive actions**, the setting that lets keys carry out sensitive Admin API requests such as inviting members, leaves a record in the Compliance API's Activity Feed. Look in `claude_organization_settings_updated` for the update called `api_key_sensitive_actions_enabled`.